**What draws on usage credits in Claude Approvals classifiers**

Charges for Claude Approvals classifiers come out of the organization's usage credits, are measured in tokens, and arise when a run calls a model. A classifier answers a question about a pull request for a rule to use. Of the two built-in ones, the classifier billed as Code Review is `claude/code_review`, and the one charged for every answer that involves a model call is `claude/diff`. Claude Approvals is offered as a public beta on Team and Enterprise plans.